**Limiting hours-long Claude Code runs to certain groups**

Runs that last for hours and consume more tokens than an ordinary session are a reason to choose deliberately who can start them. In Claude Enterprise these runs come from Claude Code dynamic workflows, which are enabled organization-wide by default. That default alone doesn't give access to people on custom roles, since at least one of their roles has to grant the capability. A group is kept out by leaving "Claude Code dynamic workflows" off in its role, though a member who gets it from another custom role still has it.